When `stop_reason` equals `"tool_use"` in a Claude Messages API response, Claude is asking the application to run client tools, the tools that execute in the developer's code. Such a response holds one or more `tool_use` blocks. Each block gives the tool's `name`, the arguments in `input`, and an `id`. With Anthropic's Python SDK:

```python
tool_use = next(block for block in response.content if block.type == "tool_use")
print(tool_use.name, tool_use.input, tool_use.id)
```

This snippet reads only the first block; a response may contain more.